**Token counts look low on a reseller customer's long conversation with thinking blocks. Our Messages calls send their profile ID, but the counting call doesn't. Related?**

It can be. The customer's `passthrough` user profile (the `uprof_` record for a company that buys API access from you) is expected to stay the same across a conversation. If requests switch between that ID and another ID or no ID, the Claude API's token count can leave out the earlier thinking blocks. A counting call without the ID is such a switch.

Send the ID when you count tokens, in the same header your Messages requests use:

```text
anthropic-user-profile-id: uprof_011CZkZCu8hGbp5mYRQgUmz9
```